Checking whether files outlived Claude Code's retention period takes two attributes of the `claude_code.retention_sweep` OpenTelemetry event (v2.1.227 or later). Overdue files that the sweep couldn't delete, such as ones held open or blocked by permissions, land in `files_past_cutoff`. Stale folders under `skills/synced/` or `plugins/synced/` land there too, trashed or not, so discount them; whatever remains above zero signals files kept too long. A reading of zero is not conclusive, because a whole directory that couldn't be removed is recorded with the listing and deletion errors in `error_count`.